A marketing manager asks Sofia for a "Go now" button that sets the team's deployed agent setup to work on request. Sofia wires it up in TypeScript and annotates the result with the deployment's type, assuming that she gets the same object back.

The call she needs in the Anthropic TypeScript SDK is `client.beta.deployments.run`, part of beta Managed Agents. It takes the deployment's ID first and sends POST /v1/deployments/{deployment_id}/run:

```ts
client.beta.deployments.run(deploymentID, { ...params });
// POST /v1/deployments/{deployment_id}/run
// returns BetaManagedAgentsDeploymentRun
```

Her type annotation has to change. `run` returns a `BetaManagedAgentsDeploymentRun`, the object for that run, rather than a `BetaManagedAgentsDeployment`. This sets it apart from neighbouring methods such as `pause`, `unpause`, `update` and `archive`, which hand back the deployment object.